**New to this: once a customer's Claude connection ends, can my queued jobs still be billed to them?**

They can't. After a Claude Platform OAuth connection ends, the Claude API turns away requests that bill that customer and returns this error:

```text
user_profile_billing_not_authorized
```

The connection's tokens stop working too, so queued jobs holding its access token will fail, and its refresh token can't get them a new one.

There's one caveat for older links. If the connection was approved with the deprecated `org:billing_attribution` scope instead of the current `billing:attribution`, an access token from it might go on working until it expires. Claude Platform OAuth is a Beta Service, so its behavior can change.